A solar-installation company on Claude Platform on AWS has an agent that drafts crew schedules each evening. The job still shows as active, yet no schedules have appeared for a week, and the history holds one rejected attempt per evening. The agent's model was retired around the time this started.

The job is a scheduled deployment in Claude Managed Agents (beta), which starts sessions on a cron schedule. On Claude Platform on AWS, a deployment whose model is retired stays active, and every scheduled trigger records a `session_creation_rejected_error` run. An alert that only watches for paused deployments would miss it.

Two steps end the failures. The developer first makes the agent changes for the retired model. Next, she updates the deployment and passes the same agent ID in `agent` (`Agent` in C# and Go), which moves it to the agent's latest version.